Anthropic's Global-MMLU table for Claude reports results on a multilingual version of the MMLU test set, and it has 15 rows: English and 14 other languages. Those rows show which languages have published scores. They do not mark the limit of what Claude can do, because Claude is capable in many languages beyond the benchmarked ones. A developer building on the Claude API should run tests in every language relevant to the use case, whether that language appears in the table or not.